Checking and renewing the server certificate of a Claude Enterprise MCP tunnel becomes your task in exactly one of the three certificate options. That same option is the one where the certificate authority (CA) key lives in your own certificate system instead of the deployment. The CA is created by you and afterward added by an Owner (Owner or Primary Owner). Its name is "your own server certificate."